A greenhouse climate-control assistant should ask a more capable model before changing irrigation schedules, but requiring that call returns an error with the model its developer picked.

When the beta advisor tool (header `advisor-tool-2026-03-01`) can't be forced through `tool_choice`, prompt the executor, the model doing the task, to call it. For executors other than Opus models, use the mid-conversation nudge: a short reminder, sent as its own user message before the second assistant turn if no advisor call has happened yet. In Anthropic's testing it raised pass rates on Claude Haiku 4.5 by roughly 7 percentage points. Opus executors should not be nudged, since pass rates fell slightly; they have a separate prompting approach for increasing advisor calls.

Prompting guarantees nothing, so track the call rate in Python:

```python
called = any(
    block.type == "server_tool_use" and block.name == "advisor"
    for block in response.content
)
```